A parameter name shared by the query, the headers and the body of a request became supported in Anthropic's Ruby library on 2025-04-08. Name clashes with Ruby internals were handled that day too, by renaming the colliding fields, and values inserted into URL paths (path params) started being escaped. The Anthropic Ruby SDK delivered these three changes in its 0.1.0-alpha.1 alpha.